**Q: Am I right that the litigation-legal plugin's template for aiding and abetting breach of fiduciary duty requires knowing participation by the defendant?**

You are. The claim-chart skill in Anthropic's litigation-legal plugin lists four baseline elements for this claim, and knowing participation is the third:

1. Existence of a fiduciary duty
2. Breach of that duty by the fiduciary
3. Knowing participation in the breach by the defendant
4. Damages proximately caused

The second element concerns the fiduciary's breach, while the third concerns the defendant's part in it. All four are subject to the law of the controlling jurisdiction, whose pattern jury instruction or governing statute should be confirmed before mapping.